Once a tool call has been answered and the person types a follow-up question, Claude starts reasoning afresh if thinking is enabled on the Claude API. What triggers this is the arrival of a `user` turn that sits outside the tool use cycle, meaning outside the tool request and its result. Anyone estimating remaining space should include that reasoning: it is the thinking block of the current `assistant` turn, and it counts toward the context window.